At two in the morning, an on-call engineer sees a coding session making strange outbound requests and suspects it has been compromised. His instinct is to kill the machine immediately. The session runs in a Claude Code self-hosted environment, which is in public beta on Team and Enterprise plans and executes cloud sessions on runners inside the company's network.

Order matters here, and killing the runner is not the first step. He should open the **Activity** tab, open the suspect session's menu, and select **Revoke token**. He does this before stopping the session's runner and before revoking the environment secret, the credential that registers runners and picks up queued sessions. Once the token is revoked, no runner can resume that session. Replacing the environment secret comes after.